Halfway through the afternoon, Tom, a property manager, has to leave for a site visit. At his desk he started a Claude Cowork session in the Claude Desktop app that browses contractor websites for quotes. His old habit was to stay in his chair until such jobs finished, in case they needed a correction.

He can leave. For browser use, where Claude drives a browser during a task, a Cowork session started on desktop can be steered from web or mobile while the Claude Desktop app stays open. Tom leaves the app running on his office computer, opens the same session in the Claude mobile app or at claude.ai, and redirects Claude from there. Web and mobile access to Cowork covers Pro, Max, Ultra and Team plans (beta on Team), plus Enterprise plans when an owner enables it.